How much do dropped `thinking` blocks change an application's eval scores and token usage? Under preserved thinking on the Claude API, a block becomes invalid when the `system` prompt, `tools`, or messages before it are edited. For a project that already has an eval, both measures can be compared with and without the dropped blocks. Claude Code's `claude-api` skill performs that comparison as part of `/claude-api preserved-thinking-migration`.